`write:claude_code_managed_settings` is the scope that an Admin API key needs in order to call Delete RBAC Group Claude Code Managed Settings, the endpoint at `DELETE /v1/organizations/claude_code/managed_settings/rbac_groups/{rbac_group_id}`. The key must be an organization-level Admin API key that carries this scope. The endpoint is part of the Claude Code Managed Settings API, a beta that is available to Claude Enterprise organizations only.